**I assumed the Claude API auto-downgrades flagged Opus requests just like the chat app does. That's the default everywhere, right?**

Not on the API. Automatic model switching, where a request flagged by safety classifiers is re-run on a less capable model, is off by default on the Claude API for Claude Opus 5.6, Opus 5.5, and Opus 5. You have to opt in and configure fallbacks before any switch happens there.

Your assumption does match the Claude apps and Claude Code. In those products switching is enabled by default the first time you select one of these Opus models, and it stays on until you turn off **Switch models when a message is flagged** (under **Settings > Capabilities**, or **Config > MODEL & OUTPUT** in Claude Code).